Elena manages eight reps, and every one of them prepares differently. One writes bullet lists, another writes essays, and a third skips objections entirely, so reviewing their notes before a big call takes her far too long. One rep has already tailored the `/call-prep` skill, which comes from the Sales plugin for Claude Cowork, to the way the team sells. That customized skill now carries the discovery framework, the objection playbook and the sheet format. Sharing it with teammates solves Elena's problem on both sides: every rep walks into calls with the same prep, and managers can read any sheet the same way. Elena asks that rep to share the customized `/call-prep` with the rest of the team.